A Claude Managed Agents (CMA) session dispatched on Kubernetes gets `120s` by default to reach a running pod that collects its work item. Doubling that wait gives the queue's reclaim window, and the `cma-dispatcher` flag behind both is `-handoff-wait`. A single CMA API request fails after `30s` unless `-api-request-timeout` says otherwise. Checks of the sandboxes against the API happen every `5m`, a period set by `-sweep-interval`.